Traditional tool calling with the Claude API can sometimes batch several operations into a single turn. The cost, as the Claude Cookbook tutorial of November 24, 2025 pointed out, is that all the raw data the tools return passes through the model's context. Programmatic Tool Calling (PTC) avoids that cost: Claude writes code that calls the tools and processes their results inside the code execution environment. In the tutorial's expense example on `claude-sonnet-4-6`, that code parsed JSON, filtered by status and summed amounts by category there.